**Large fixed preamble, short varying requests**

A document-processing job on the Claude API sends many tool definitions and a long system prompt, followed by a brief message that differs each time. It can alter the text of that message or its images and still read tools and system from the prompt cache, since only the messages tier is lost. The same holds for one request parameter that such jobs may want to vary call by call: `tool_choice`.